Is a Skill uploaded through the Claude API's `/v1/skills` endpoints private to the person who uploaded it? It is not. All members of that workspace can access it, because the sharing scope of custom Agent Skills on the Claude API is workspace-wide. This applies to the Claude API itself; the sharing model changes with the place a Skill is used, and a Skill uploaded through the API is not available on claude.ai.